A support engineer is checking a link a teammate drafted by hand, and the teammate has added an extra word after the ledger part of the address to point at the transactions list. She wants to know whether that word belongs there.

According to the tres-ledger-link skill in the TRES Finance plugin for Claude Code, it does not. The base URL is always the organization's subdomain followed by `/ledger`, and `/ledger` alone already is the Transactions tab, so no path segment comes after it:

```
https://<org-subdomain>.tres.finance/ledger
```

Filters go into a query string appended after `?`. A link limited to Ethereum activity therefore looks like this:

```
https://<org-subdomain>.tres.finance/ledger?platforms=ethereum
```

The skill's validation checklist repeats the rule: the path is exactly `/ledger`, with no tab suffix and no `?id=...`.